Users of Claude Desktop on third-party (3P) can sign in at their organization's identity provider in one of two ways: through the system browser, or through the Microsoft Entra broker that the operating system provides. An administrator who changes nothing gets the system browser. To choose explicitly, the administrator sets the value `browser` or the value `broker` in the enum key `inferenceIdpAuthFlow`, which the app has read since version 2.7032.0.